Misspelled modifiers and unknown action names are two keybinding errors that Claude Code warns about in its debug log. With a misspelled modifier such as `ctl+k`, Claude Code ignores the whole binding, and the fix is to write `ctrl+k`. With an unknown action name, such as a typo of a registered action, Claude Code skips the binding and keeps any default binding for that key in effect.